**`claudeCode.claudeProcessWrapper` and binaries older than v2.1.339**

`claudeCode.claudeProcessWrapper` in the Claude Code VS Code extension passes the bundled binary path, when present, as the first argument. A `claude` binary earlier than Claude Code v2.1.339 reads that path as a prompt and can fail with `unknown option` errors. On macOS or Linux, set the wrapper to an executable shell script that drops its first argument and passes the rest to the earlier binary.

```sh
#!/bin/sh
shift
exec /path/to/older/claude "$@"
```